Writing, running and debugging Apex each map to a skill in the Salesforce Development plugin. Generating, refactoring or reviewing a class belongs to the primary authoring skill, `platform-apex-generate`. Executing a `.apex` file or pasted snippet as anonymous Apex on the connected org, with the debug log captured and errors surfaced, is handled by `platform-apex-anonymous-run`. A user who hits governor limits, reads stack traces or analyzes debug logs gets troubleshooting with 100-point scoring from `platform-apex-logs-debug`.